**"Reduce motion" in Claude Code's `/config` on Linux**

"Reduce motion" is an option in Claude Code's `/config` menu, and turning it off restores animations that are holding still. It became relevant to Linux users in Claude Code 2.1.354 (December 21, 2026). That version changed most animations to stay still on Linux when the GNOME desktop was set to reduce motion. The change covered most animations, not every one.